An admin on a Claude Team or Enterprise plan who wants Claude to send email or update files in Microsoft 365 makes that decision tool by tool. Every such action, called a write tool, is marked Always allow, Needs approval, or Blocked, and the choice takes effect on saving. The place to do this is the "Microsoft 365" entry under Organization settings > Connectors. When only some people should have these abilities, an Enterprise organization can enable the Microsoft 365 connector's write tools for them through custom roles.